Could a token be pasted once into a settings file and reused from then on? Omar, a computer science student writing his first macOS video app with the Zoom Video SDK, asks this while filling in his environment variables.

The macOS Video SDK reference in the partner-built Zoom plugin, found in the GitHub repository anthropics/knowledge-work-plugins, points against it. It lists `VIDEO_SDK_TOKEN` as a runtime-only value and states that it "is server-generated and short-lived." A value that lasts a short time is a poor fit for a fixed setting.

Two required variables in the same reference show how the token reaches the app. `ZOOM_VIDEO_SDK_SECRET`, which is server only, is used for JWT signing of the token. `VIDEO_SDK_TOKEN_ENDPOINT` is the URL from which the desktop app fetches it. Omar has his server generate `VIDEO_SDK_TOKEN` and his app fetch it at runtime.